# Code Mode in Claude Code

Code Mode is an experimental Claude Code feature in which Claude writes scripts that call its tools. It is off until a user turns it on in their own Claude Code `settings.json` file. That includes Code in Claude Desktop on third-party (3P), the embedded interface that runs the same Claude Code engine as the standalone CLI.